A load-testing agent kicks off long test runs, reports each one to Claude as not finished yet, and delivers the numbers several turns later. Its developer asks what happens to those interim reports if the stored conversation expires mid-run and has to be uploaded again.

The agent uses async tools with the SDK thread helper for message threads, a beta Messages API feature (header `message-threads-2026-08-12`). When the API can't continue a thread, the helper replays the full conversation in a new create request. That replay resends two kinds of block as the code originally sent them: a `tool_result` block with `status: "running"`, and a later block for such a call.

One case does need action. If a call to the helper fails before a response starts, for example with an API error, the helper drops that call's messages, so the agent must send them again.